How you update the Claude Desktop app depends on the install: a Microsoft Store install updates in the Store, Windows otherwise uses **Help > Check for Updates…**, and macOS uses **Claude > Check for Updates…**. Updating matters if you want the Code tab's arrangeable panes, its terminal, its file editor, or its view modes, since all four need v1.2581.0 or later.